The data residency premium on Claude reaches all token pricing categories. On Claude 4.6 and later models, US-only inference selected through `inference_geo` multiplies input tokens, output tokens, cache writes and cache reads by 1.1. A prompt cache hit on Claude Opus 5.6, normally $0.20 per million tokens, therefore costs $0.22. Claude Haiku 5.5 has higher prices for prompts over 100,000 tokens, and the 1.1x multiplier is applied to those higher prices too.